**Our Kubernetes cluster has a quota that caps memory. How much does each server need for self-hosted Claude Managed Agents 0.20.0, and is there a way around raising the quota?**

Allow 6 GiB per server. Under a quota or policy that permits less, the server doesn't start. The alternative is to set `server.resources.limits.memory` to `4Gi`, which retains the old limits on both memory and session size:

```yaml
server:
  resources:
    limits:
      memory: 4Gi
```

This is a chart value, so it sits outside `server.config` in your server values file, `cma-server-values.yaml`. Make the edit in the new release's copy of the file.